Large static context, repeated calls, and still zero cache reads: in the Claude Messages API this symptom often means that the cache marker sits on a block that varies. If five fixed system blocks precede a sixth holding a timestamp and the user's message, marking the sixth produces a new hash and a billed write every time, while blocks 1 to 5 never receive an entry. The remedy in Claude prompt caching is to shift `cache_control` to block 5, the last block that is the same across requests, so subsequent requests read the cached prefix.